Reps are repeated runs of an eval, and their confidence intervals show how noisy a score is. In a hill-climb on a Claude-powered app whose tuned prompt generates an artifact (a memory store, for instance), reps have a blind spot when each variant is built once and every rep reads that one build. They then capture only the noise of scoring a fixed build. The build's own run-to-run variance gets a single sample per variant, no gate in the loop can see it, and it can be the larger of the two noise terms.